**One feature for formats, labels and clean openings**

Imagine an application with three prefills, meaning partial assistant messages given to Claude: one forces YAML, another constrains a classification, and a third skips an introduction. Claude 4.6 and later models and Claude Mythos Preview refuse all three on the last assistant turn with a 400 error. A single Claude Platform feature is a migration option for each case, because it was built to make responses follow a schema that the developer provides. That feature is structured outputs.